**A null check that stops identifying refusals**

Some code treats a Claude Messages API response as refused whenever the object describing the stop is non-null. That shortcut matches the default behavior, where only a `refusal` populates the object, with the policy category behind it, and all other stop reasons leave it `null`. It breaks for requests that enable the Resumable Messages beta, since each of their responses carries the object and its `type` mirrors `stop_reason`. The field in question is `stop_details`, and testing `stop_reason` for `refusal` avoids the problem.